**Decision Guide: Choosing an Active-User Metric**

This guide follows the metrics-review skill in the product-management plugin of Anthropic's knowledge-work-plugins repository. DAU, WAU and MAU count unique users who perform a qualifying action in a day, a week or a month.

**Decision 1: What counts as active?** A login, a page view and a core action are all candidates. The skill says to define the term carefully, because different definitions tell different stories.

**Decision 2: Which timeframe fits the product?**

| If the product is used | Examples | Watch |
|---|---|---|
| Daily | Messaging, email | DAU |
| Weekly | Project management | WAU |
| Less often | Tax software, travel booking | MAU |

**Decision 3: What does stickiness indicate?** Stickiness is the DAU/MAU ratio, the fraction of monthly users who come back daily. The skill reads a value above 0.5 as a daily habit and a value below 0.2 as a suggestion of infrequent usage. It ranks the trend above the absolute number, so the main question is whether active usage is growing, flat or declining. It also calls for segmenting by user type, since power users and casual users behave very differently.

**Decision 4: What belongs beside the count?** Active-user counts sit in the skill's engagement group of L1 (health indicator) metrics, which asks whether active users are getting value. That group also holds core action frequency, session depth and feature adoption. Whether users return is a separate question, answered by the retention group: D1, D7 and D30 retention (return after 1, 7 and 30 days), cohort retention curves, churn rate (the percentage of users or revenue lost per period) and resurrection rate (the percentage of churned users who come back).